**Questions New Contributors Ask About Claude for Legal**

The answers come from CONTRIBUTING.md in Anthropic's anthropics/claude-for-legal repository.

**A bot commented on my pull request. What does it want?**
On a contributor's first pull request, the CLA Assistant bot links to the CLA (`CLA.md`) and asks for confirmation. Replying `I have read the CLA Document and I hereby sign the CLA` makes the check pass, and it has to be done only once.

**Where do a plugin's instructions live?**
They live in two layers. `<plugin>/skills/<skill>/SKILL.md` is narrow and task-specific, setting out step by step what a single skill does. `<plugin>/CLAUDE.md` is wide, acting as the plugin-level safety net with the shared guardrails and the practice profile.

**Which guardrails are shared?**
The guide names premise verification, a destination check, source-tag discipline, a cross-skill severity floor, a pre-flight citation banner, "verify user-stated legal facts" and "Scaffolding, not blinders."

**I am changing only one skill. Do I still need to read `CLAUDE.md`?**
Yes, and before you edit. What the skill should say and omit is shaped by that file's practice profile, integrations table, shared guardrails and decision-posture statement.

**My skill should refuse some questions. Where does that rule go?**
It goes in the skill. When "I decline to compute" is the right answer to a category of question, the guide asks for it to be baked in as a hard gate, making the decline pathway "a scaffold, not an escape hatch." The `legal-clinic` plugin's `/deadlines` do-not-compute rule is the model: plainly stated, non-overridable and owned by the skill.